A URL pattern listing, meaning a Claude connector where each customer enters their own server URL, has a preferred order of authentication types:

1. Client ID Metadata Document (CIMD). Every customer's authorization server must advertise both `"client_id_metadata_document_supported": true` and `"none"` in `token_endpoint_auth_methods_supported`.
2. Dynamic Client Registration (DCR). Every customer's authorization server must expose a `registration_endpoint`.
3. Credentials entered at connection time, when customers' authorization servers support neither. Each customer then creates an OAuth client for Claude themselves.